**Q: A `cmek_preserve` activity turned up in our Claude Compliance API feed. Does it prove that a person made the decision?**

It doesn't. In Access Transparency, `cmek_preserve` records that Anthropic preserved specific content beyond the standard retention window. Preservation ordinarily follows human review, but the event is written whether a human reviewer or an automated safety pipeline initiated it, because it reflects a change in your content's retention state. It is the only Access Transparency event that automated processing can initiate; `anthropic_access` events come from human views alone. To list preservation events:

```bash
curl --fail-with-body -sS -G \
  "https://api.anthropic.com/v1/compliance/activities" \
  --data-urlencode "activity_types[]=cmek_preserve" \
  --data-urlencode "limit=50" \
  -H "x-api-key: $ANTHROPIC_COMPLIANCE_ACCESS_KEY" \
  -H "anthropic-version: 2026-10-21"
```